**Q: Just starting to plan. What are my options for deploying an MCP tunnel for Claude Enterprise, and how do I choose?**

There are two ways to deploy the MCP tunnel stack, and your infrastructure points to the one to use:

- **Helm**, for deploying on Kubernetes
- **Docker Compose**, for deploying on a Linux host

Release 3.0.0 (December 15, 2026) served both, as the first published release of Helm chart 3 and of the reference Docker Compose file.

Whichever you pick, verify the release before deploying, using the same step on either path. If you already have a research preview tunnel in claude.ai, read "Upgrading from research preview" first. Its page shows a **Beta** badge or **Beta token**, or lacks a **Connect tokens** section.